A car-repair diagnostics chat tags each turn for a weekly quality review. Its rule is that a reply with no handover marker came from the requested model, yet some replies tagged that way name another model.

On the Claude API, server-side fallback (beta header `server-side-fallback-2026-07-01`) lets a second model run after a refusal. A response without `fallback` blocks can mean two things. The requested model may have answered, and then `usage.iterations` has no `fallback_message` entry. Or sticky routing, which sends later turns of a conversation straight to a fallback model that already answered, served the turn: `fallback_message` is present and the requested model has no entry.

Test for that entry, and take the author from the top-level `model`. In Python, on the parsed JSON:

```python
fallback_ran = any(i["type"] == "fallback_message"
                   for i in resp["usage"]["iterations"])
author = resp["model"]
```